A federation rule access token with the `org:admin` scope cannot manage admins through the Admin API in a Claude Console organization. Despite the scope, it is unable to invite an admin, give a member the admin role, or change or remove an admin. An access token from signing in with the `ant` CLI can do these things if the signed-in user is an admin and, when IP allowlisting is on, the address is listed.